`fixedEffort:` ranks first when Claude for Foundation Models, the beta Swift package, works out the effort level for a request. A value given to `ClaudeLanguageModel` applies to every request and takes precedence over the per-request reasoning hints of Apple's Foundation Models framework. When no effort is sent at all, the Claude API uses the model's default level, which differs by model. The pinned level must be one that the model accepts.

```swift
ClaudeLanguageModel(
  name: .opus5_5,
  auth: .appAttest(clientID: "clid_..."),
  fixedEffort: .xhigh
)
```